**Where is the "session completed successfully" webhook in Managed Agents? I only see one about termination.**

`session.status_terminated` is the one to use. It fires when a session ends, on completion and on error alike, so the name should not be read as "crashed". A failure-rate chart that counts every such event as an error would count healthy sessions too.

Since the payload carries only the event type and IDs, fetch the session by `data.session_id` to see its current state. In the Python SDK that call is `client.beta.sessions.retrieve(data.session_id)`.

In multiagent sessions, this event also represents the end of the primary thread. `session.thread_terminated` is limited to child threads and never reports the primary one.